Delete External Key on Claude Platform on AWS is served from a regional host, `aws-external-anthropic.$AWS_REGION.api.aws`. The curl request is signed with AWS SigV4 using an access key ID and secret access key, and it sends a session token header and an `anthropic-workspace-id` header:

```bash
curl https://aws-external-anthropic.$AWS_REGION.api.aws/v1/organizations/external_keys/$EXTERNAL_KEY_ID \
    -X DELETE \
    -H 'anthropic-version: 2026-10-21' \
    --aws-sigv4 "aws:amz:$AWS_REGION:aws-external-anthropic" \
    --user "$AWS_ACCESS_KEY_ID:$AWS_SECRET_ACCESS_KEY" \
    -H "x-amz-security-token: $AWS_SESSION_TOKEN" \
    -H "anthropic-workspace-id: $ANTHROPIC_AWS_WORKSPACE_ID"
```

Deletion of the external key config is rejected if any workspace still references it.